**A user is mid-chat and the tool call lacks `location`. Now what?**

*Claude API, `claude-opus-5-6`. I thought `is_error` was only for tools that ran and crashed, and this one never ran.*

It covers invalid calls too. Keep the conversation going by answering the `tool_use` block with a `tool_result` that names the problem:

```json
{
  "role": "user",
  "content": [
    {
      "type": "tool_result",
      "tool_use_id": "toolu_01A09q90qw90lq917835lq9",
      "content": "Error: Missing required 'location' parameter",
      "is_error": true
    }
  ]
}
```

Claude can then call the tool again with the missing information filled in. Put a limit on how many retries your loop accepts. During development, the better fix is to retry the request with more-detailed `description` values in the tool definitions, since invalid calls usually point to too little information.